`incident-investigate` also serves as the standing sorting layer for a team's alert feed in Anthropic's claude-tag-oncall plugin. It applies a signal-vs-noise ladder: repeats, twins and storms are folded into one thread, flapping and stale alerts are flagged once, and chatter is silenced. Claude never acks or clears those flapping or stale alerts. In addition, the skill drafts fixes for bad alert rules and offers an optional scheduled review of alerts that nobody replied to.